**Uptime matters a lot for the MCP tunnel we're about to deploy with Anthropic's Helm chart. Which provisioning mode is safer when the tunnel token gets rotated?**

Choose programmatic access, where the chart's setup component authenticates through Workload Identity Federation. The chart then handles token rotation atomically, which suits stricter availability requirements.

Manual rotation leaves a gap. The **Rotate token** button in the Claude Console invalidates the current token at once, and any pod that restarts with the old token (eviction, node drain, OOM) cannot reconnect until you update the `mcp-tunnel-token` Secret and the rollout completes. If you do stay manual, update that Secret promptly after rotating.

The programmatic route is to increment `tunnel.tokenVersion` and run `helm upgrade` with `--set setup.force=true`. MCP tunnels on Claude Platform are in research preview.